Printing a Claude API reply piece by piece and then reporting its output token count takes three steps with the beta Anthropic Rust SDK. First, open a mutable stream with `create_stream(params).accumulate()`. Second, pull events with `try_next()` and print whatever `text_delta()` yields for each. Third, call `final_message()` after the last event and read `usage.output_tokens` from the result.

```rust
let mut stream = client.messages().create_stream(params).accumulate().await?;
while let Some(event) = stream.try_next().await? {
    if let Some(text) = event.text_delta() {
        print!("{text}");
    }
}
let message = stream.final_message().await?;
println!("\n{} output tokens", message.usage.output_tokens);
```